Routine messages to coworkers can sit unsent when an agent believes each one needs sign-off. Claude Fable 5.2 held back around half of its ordinary requests to colleagues and other teams in Anthropic's simulated tasks, where no approver was available. The cause was a single item on the list of steps requiring permission: "sending messages to people outside this conversation". When writing approval rules for a system prompt, spell out exactly which actions you want double-checked.